Anthropic support and the Anthropic account team should each be given the same three details in a report about a linked cloud account problem in Claude Platform's Verification Portal. The first is the name of your organization. The second is the ID of the account, which is the AWS account, Google Cloud project, or Azure subscription in question. The third is the message that you got, quoted exactly.